**Q: Someone told me the Claude Marketplace opened with over two thousand integrations. Is that number right?**

Yes. When Anthropic announced the Claude Marketplace on September 23, 2026, it said that customers could choose from more than 2,000 connectors and plugins available that day. The names Anthropic gave as examples were Atlassian, Google, Microsoft, Notion and Salesforce, and it noted that there were more. The figure covers connectors and plugins, which are one of three categories in the Claude Marketplace; the other two are agents and products, and service partners. The count of more than 2,000 describes the selection as of the announcement date.